`npm run build`, `npm start` and `npm run dev` are the three commands that the mcp-builder skill's Node/TypeScript guide (anthropics/skills, for projects already on MCP SDK v1) gives for building and running a server. The first builds the project, the second runs the server, and the third runs it in development with auto-reload. The guide says to always build the TypeScript code before running it, and not to consider the implementation complete until the build succeeds.

```bash
# Build the project
npm run build

# Run the server
npm start

# Development with auto-reload
npm run dev
```